# Design note: measuring adoption after a Claude Enterprise rollout

**Context.** Our company moved from the Team plan to the Claude Enterprise plan, which is built for organizations that want scalable AI across teams together with advanced security and compliance controls. We kept every Team feature, since Enterprise includes all of them. As part of the rollout we are promoting the plan's connectors for workplace tools. These link Claude to Google Drive, Gmail, Google Calendar, GitHub, Microsoft 365, and Slack, so that it can search existing documents, emails, calendars, and team communications and retrieve context from them with no manual uploads.

**Goal.** Leadership wants a dashboard that shows whether engagement with Claude grows after this push.

**Options.** Enterprise includes two APIs that give programmatic access to data about our use of Claude.

1. The Analytics API returns aggregated engagement and adoption metrics for the organization.
2. The Compliance API returns Claude usage data that includes activity logs, chat histories, and file content, and it can filter by user and by time range.

**Decision.** The dashboard will be built on the Analytics API. The question is about adoption across the organization, and aggregated metrics are what that API provides.

**Rejected alternative.** We considered deriving the numbers ourselves from Compliance API data. That would mean pulling detailed records and summarizing them, which is extra work when the dashboard shows only aggregates and has no use for chat histories or files. The Compliance API remains the right tool for a different kind of task, namely retrieving the activity, chats, or file content associated with a given user over a given period.